**Q: Our drafts keep going out with capitalized terms that nobody ever defined, and it drives me mad. Does the Definely plugin for Claude have anything aimed at that?**

It has three tools that deal with defined and undefined terms in a contract. Definely's Claude marketplace listing includes:

- `get_list_of_defined_terms`
- `get_list_of_undefined_terms`
- `find_undefined_terms_in_this_text`

Two of the three concern undefined terms, which is the problem you describe, while the first concerns terms that do have a definition. They fit one of the capabilities that Definely claims for its MCP (Model Context Protocol) server, namely resolving definitions. Definely's plugin is a set of structured contract review tools for legal teams, with 20 tools in total.